One agent (`search-ads-analyst`), four slash commands (`/campaign-report`, `/pacing`, `/search-terms`, `/wasted-spend`) and five skills make up most of Windsor.ai's search advertising plugin for Claude. Two skills are named for platforms, `google-ads` and `microsoft-ads`, and three for tasks: `search-ads-get-started`, `search-ads-insights` and `search-ads-manage`. In the Claude marketplace, this bundle is called Windsor.ai for Search Ads.